Rejected requests fill the log of a moving-company quote agent minutes after its model went from `claude-sonnet-5-5` to `claude-opus-5-6`. The agent checks truck availability and distances with tools, and its Messages API code still sets the thinking type chosen for the Sonnet model: `between_tools`.

Claude Opus 5.6 rejects the `between_tools` thinking type. The fix is to omit `thinking` from the request or set its type to `"adaptive"`. Adaptive thinking is on in both cases.

Coming from Claude Sonnet 5.5, the developer has more to review than this one value. Among other changes, Claude Opus 5.6 has higher input and output prices, so the cost per quote needs recalculating. It has a data retention requirement, and failing to meet it can also produce a 400 error. Its default effort is lower than on Claude Sonnet 5.5.